`client.beta.organization.spend_limits.increase_requests.retrieve` takes an `slir_` ID and returns the matching spend limit increase request, meaning one member's request for a higher limit. This Python SDK method corresponds to `GET /v1/organizations/spend_limit_increase_requests/{id}` in the Spend Limits API. Because it only reads, the Enterprise Admin API key needs the `read:spend_limits` scope. The API is open to Claude Enterprise organizations and closed to Claude Console organizations.

```python
import anthropic

client = anthropic.Anthropic()

increase_request = client.beta.organization.spend_limits.increase_requests.retrieve(
    "slir_01AbCdEfGhIjKlMnOpQrSt"
)
print(increase_request.id, increase_request.status)
```